New hires at a game studio arrive to find nothing to read, because most project talk sits in invite-only rooms. The studio's producer asks what the default should be. Slack has recommended public-by-default channels since its earliest days, according to Anthropic's article on how Slack builds human-agent teams, and Chief Product Officer Jaime DeLanghe suggests keeping channels public unless there is a specific reason to gate context and knowledge. The article advises making non-sensitive projects, announcements and Q&A channels public so that agent coworkers gain the knowledge they need. Agents read what the team reads, so a private channel is a blind spot for every agent that reports on it. People benefit as well: with open context, newcomers onboard into history instead of an empty inbox.